**Worked example: a template appears mid-session**

An MCP host is acting on the `pdf-processing` skill from a server that implements SEP-2640, the Skills Extension (Final, created 2026-04-23), and declares `directoryRead: true`. The host holds the skill's entry, whose `resources` field is a manifest of its files, and has a persisted content-bound approval for it.

The instructions say to pick a template from `templates/`. Because the manifest is complete, the host MAY answer from the entry alone. Directory reads matter more for `"dynamic"` skills and for trees that are not skills, but they also give the server's current view without refreshing the entry. The host wants that view and sends:

```json
{"jsonrpc":"2.0","id":7,"method":"resources/directory/read","params":{"uri":"skill://pdf-processing/templates"}}
```

The result holds `Resource` objects of the kind that `resources/list` returns (two of them shown):

```json
{
  "resultType": "complete",
  "resources": [
    { "uri": "skill://pdf-processing/templates/invoice.md",
      "name": "invoice.md", "mimeType": "text/markdown" },
    { "uri": "skill://pdf-processing/templates/receipt.md",
      "name": "receipt.md", "mimeType": "text/markdown" }
  ]
}
```

The manifest lists `invoice.md` but not `receipt.md`, which the server added later. Under the held entry the host MUST NOT read `receipt.md`, and it MUST NOT show it to the model as one of the skill's files. Being unlisted fails verification in the same way that a mismatched digest does.

To reach the file, the host calls `skills/get` with `skill://pdf-processing/SKILL.md`. The returned `resources` set differs from the approved one, which revokes the persisted approval. The host SHOULD tell the user that the skill has changed and needs re-approval, and avoid reporting a read error. After approval is granted again, `receipt.md` can be read under the refreshed entry.